`authorization_token`, the GitHub Personal Access Token on a `github_repository` resource, stays outside the sandbox in Claude Managed Agents (beta). Since the platform does not put it in the session container, nothing executing there can read it or send it elsewhere, and that includes programs the agent writes itself. The API is equally quiet about the value: responses never echo the token back to the caller.